If no email arrives after you accept Anthropic's Business Associate Agreement (BAA) on Claude Models on Google Cloud (Anthropic managed), check whether a workspace uses your own encryption key. A single workspace with a customer-managed encryption key is enough that Anthropic might not send the acceptance record. The alternative is in the Claude Console, where the **HIPAA compliance** card lets you download the BAA once you have accepted it.